When any organization that an API key reaches disallows deleting a certain kind of project through the Claude Compliance API, a project delete in the new projects experience can answer 403 with this text:

```text
One of the organizations your API key reaches has compliance settings that do not allow this kind of project to be deleted through the Compliance API, so this request cannot tell whether the project exists. Nothing was deleted.
```

A previous call may already have removed the project. Do not resend; your Anthropic representative is the contact if deletion is needed. The `error.details.error_code` value is `organization_compliance_restricted`.